An Agent tool call with `resume` can be aimed at an agent that has not finished yet. In the Claude Agent SDK for TypeScript, version 0.2.75 gave this case its own status on `AgentToolOutput`. The call has the shape shown below, and when its target is a still-running agent, the status that comes back is `queued_to_running`.

```ts
Agent({resume})
```